**Ruby Bedrock client: is the region argument mandatory?**

*I've seen `Anthropic::BedrockClient.new` written both with and without arguments. Which is correct for calling Claude on Amazon Bedrock from Ruby? I thought you always had to pass the region in code.*

Either form works. Called with no arguments, the client resolves its region from the `AWS_REGION` environment variable. Passing `aws_region:` sets it explicitly. You then call `client.messages.create` with a model ID prefixed by `global.` for global routing or `us.` for the US regional endpoint (CRIS) on `bedrock-runtime`:

```ruby
require "anthropic"

# Alternative: Anthropic::BedrockClient.new reads AWS_REGION
client = Anthropic::BedrockClient.new(aws_region: "us-west-2")

message = client.messages.create(
  model: "us.anthropic.claude-opus-4-6-v1",
  max_tokens: 256,
  messages: [{role: "user", content: "Hello, world"}]
)
```

Claude Opus 4.6 on Bedrock needs an SDK version that predates the `2026-10-21` API version default.